How much of the upgrade checklist applies to a simple app? A museum's exhibit-caption writer uses one model, never controls a screen and consults no second model. Its code does assemble the conversation by hand.

For a move from Claude Fable 5.1 to Claude Fable 5.2, four review items are conditional:

- The history-editing test applies if your code builds the `messages` array itself. The museum's does.
- The model-switch check applies if a router or fallback moves conversations between models.
- The move to `computer_toolset_20260801` applies if you use the `computer_20251124` computer use tool outside Amazon Bedrock.
- The advisor update applies if you use the advisor tool with a Claude Fable 5.2 executor.

Rerunning evals, with an effort sweep from the default `high`, carries no condition. The museum has two jobs: the history test and the evals.